**Q: I figured that scrolling with the computer toolset in the Claude beta Messages API just means pressing PageDown through a keyboard action. Isn't that how it's meant to work?**

No. The computer toolset has a dedicated `scroll` action, whose input type is `BetaComputerScrollInput`, and its description rules the keyboard approach out: "Do NOT use PageUp/PageDown to scroll."

The `scroll` action scrolls the screen at a specified (x, y) pixel coordinate. When `coordinate` is omitted, the scroll happens at the current cursor position instead. This input scrolls down at a point 640 pixels from the left edge and 400 pixels from the top edge:

```json
{
  "scroll_amount": 5,
  "scroll_direction": "down",
  "coordinate": [640, 400]
}
```